**Questions and answers: reviewing a draft hookify rule**

A developer has drafted a rule for the hookify plugin (anthropics/claude-plugins-official), meant to flag logging calls in file edits, and saved it as `.claude/hookify.rule1.local.md`:

```markdown
---
name: my-rule
enabled: true
event: file
pattern: log
---

Warning message here
```

The answers below follow the plugin's writing-hookify-rules skill.

**What is wrong with the file name?** `hookify.rule1.local.md` is one of the skill's bad examples because it describes nothing. `hookify.console-log.local.md` fits this rule and appears among the good names, beside `hookify.dangerous-rm.local.md`, `hookify.require-tests.local.md` and `hookify.sensitive-files.local.md`. Names like `hookify.md` (missing .local) and `danger.local.md` (missing the hookify prefix) are also listed as bad.

**What is wrong with the pattern?** It is too broad. The regex `log` matches "log" and equally "login", "dialog" and "catalog". The skill's better alternative is `console\.log\(|logger\.`.

**Why does the new pattern contain backslashes?** Letters match themselves, as most characters do, but special characters need escaping to be taken literally. An unescaped `.` matches any character, so a real dot is `\.`. Parentheses are escaped as `\(` and `\)`, and square brackets as `\[` and `\]`.

**Should the corrected pattern go in quotes?** The skill recommends against it. In a quoted YAML string (`"pattern"`) backslashes must be doubled, so whitespace would be `\\s`, while unquoted `pattern: \s` works unchanged. The fixed line is therefore:

```yaml
pattern: console\.log\(|logger\.
```